A report generated in memory as a byte array, a document arriving as a stream, and a PDF saved at a path can all be uploaded to the Claude Files API from Java. One builder method covers the three cases: `.file(...)` on `FileUploadParams.builder()` takes a `byte[]`, an `InputStream`, or a `java.nio.file.Path`. The example below uses a `byte[]` variable named `reportBytes` that the application has already filled. It assumes the Anthropic Java SDK 2.56.0 or later, which calls the Files API with no beta header.

```java
FileMetadata meta = client.files().upload(
    FileUploadParams.builder()
        .file(reportBytes)  // a byte[]
        .build());
```